**Q: New to the TypeScript Agent SDK here. Do I have to write a settings file to give Claude Code settings, or can I hand them over in code? And am I stuck with them once the session is running?**

A file is only one of your choices. The `settings` option accepts three forms: an inline settings object, a path to a settings file, or an inline JSON string. Whichever you pass populates the flag-settings layer, one of the layers in Claude Code's settings precedence order.

```typescript
import { query } from "@anthropic-ai/claude-agent-sdk";

const result = query({
  prompt: "Analyze this code",
  options: { settings: "./agent-settings.json" },
});
```

You aren't locked in after startup, either. Call `applyFlagSettings()` to change these settings at runtime. The `settings` option is `undefined` by default.